A rule file name can go wrong in three ways: it can say nothing about the rule, as `hookify.rule1.local.md` does; it can leave out `.local`, as in `hookify.md`; or it can drop the hookify prefix, as in `danger.local.md`. Names that avoid all three faults include `hookify.dangerous-rm.local.md`, `hookify.console-log.local.md`, `hookify.require-tests.local.md` and `hookify.sensitive-files.local.md`. These examples of naming come from the hookify plugin's writing-hookify-rules skill in anthropics/claude-plugins-official.